A parking app sends quick ticket questions to Claude Haiku, refund disputes to Claude Sonnet and monthly garage analyses to Claude Opus. All three paths are about to share one packaged rate-calculation procedure, which has only been checked on the refund path.

The procedure is an Agent Skill, a directory containing `SKILL.md` and any bundled files. Skill effectiveness varies by model, so a pass on one model does not settle the question for the others. Enterprises should require testing across the models that the organization uses (Haiku, Sonnet, Opus).

The developer takes the Skill's evaluation suite, its 3–5 representative queries, and runs it on each of the three models in the app. The approver then reviews three sets of results before the rate-calculation Skill goes to production.